`client.beta.messages` is the call path that the Anthropic SDK's refusal-fallback middleware acts on. Once registered, that built-in interceptor resends a request to a fallback model when Claude declines it with `stop_reason: "refusal"`. The beta Messages client is spelled `client.Beta.Messages` in C# and Go, `client.beta().messages()` in Java, and `$client->beta->messages` in PHP. Streaming requests are an exception to the automatic resend: the refusal can be returned as is, even when a fallback model remains.